Hana administers Claude Platform for a university research lab. A data pipeline signs in through workload identity federation, and she is deciding how much access its identity should have in the lab's workspace. She wonders whether the choice matters once the pipeline authenticates through federation.

It matters in two ways. A service account's `workspace_role` determines what the account can do in that workspace, and it also determines which workspace-scoped permissions the account can be granted when it authenticates through federation.

Hana sets the role with the Claude API endpoint `POST /v1/organizations/workspaces/{workspace_id}/service_accounts`, passing `service_account_id` and `workspace_role` in the body. The role is one of `"workspace_admin"`, `"workspace_developer"`, `"workspace_restricted_developer"` or `"workspace_user"`. The request needs an OAuth access token with the `org:admin` scope, not an Admin API key.